**Quick inventory: which tools exist in Anthropic's orchestration mode example, and who defines each?**

There are three in the Python example for the Claude API. Two are custom tools that the script defines itself, each with a `name`, a `description` and an `input_schema`: `Workflow`, which fans subtasks out to parallel agents, and `report_findings`, which subagents use to return structured results. The third is bash, an Anthropic-defined tool whose entire declaration is a type and a name:

```python
BASH_TOOL = {"type": "bash_20250124", "name": "bash"}
```

Anthropic defines that tool, but the application executes it. The example runs the requested commands locally, with no sandbox, under the permissions of the process that launched the script.